**Four mistaken assumptions about Agent Skills in the Claude Messages API**

Agent Skills are packages of expertise, such as the Anthropic-managed PowerPoint Skill `pptx`, that Claude uses for tasks like creating documents. Each assumption below sounds reasonable and is wrong.

*"A Skill is a tool, so it belongs in `tools`."* It does not. The Skills that Claude can use are listed in the `container` parameter, under `skills`. The `tools` array holds the code execution tool, which Skills require.

```python
container={
    "skills": [{"type": "anthropic", "skill_id": "pptx", "version": "latest"}]
},
tools=[{"type": "code_execution_20260521", "name": "code_execution"}],
```

*"Skills only work with `code_execution_20260521`."* That version appears in Anthropic's examples, but any current code execution tool version satisfies the requirement, and `code_execution_20250825` is one such alternative. When switching, copy the tool `type` that the code execution tool page lists for the version you want.

*"The prompt has to tell Claude which Skill to use."* Matching is automatic. Send `claude-opus-5-6` the prompt "Create a presentation about renewable energy with 5 slides" with `pptx` in `container.skills`, and it determines that the PowerPoint Skill is relevant because a presentation was requested. The prompt never mentions the Skill.

*"When the call returns, I have my deck."* At that point the deck is a file saved in the code execution container. The response gives you a file reference with a file ID. Your code must still extract that ID and then download the file through the Files API.